`policy_categories`, in a Safety Case response file for Enterprise Frontier Safeguards (beta), lists the risk categories that your team confirmed. Its rules follow the file's `determination`. With `violation`, send one to four values, none repeated, taken from the Safety Case's own `policy_categories`, or `other` if none fits. With `no_violation`, leave the field out or send an empty list. A confirmed cyber finding looks like this:

```json
"determination": "violation",
"policy_categories": ["cyber"]
```